**A GitHub profile in the output proves the swap**

Seeing the token owner's GitHub profile is the success signal when testing secret substitution in self-hosted Claude Managed Agents. The sandbox holds only a placeholder in `$GITHUB_TOKEN`, so the profile comes back because the egress gateway put the real token into the `Authorization` header. The test needs a session created with the credential's vault and a `GITHUB_TOKEN` credential that lists `api.github.com`. The command that the agent runs is:

```bash
curl -sS -H "Authorization: Bearer $GITHUB_TOKEN" https://api.github.com/user
```